The live view in a travel-planning chat backend, written in Go, sometimes lacks the opening of the agent's reply. The handler posts the traveler's question to a Claude Managed Agents session and only afterwards starts listening for events.

That order is the cause. A session's event stream delivers only events that occur after it opens, so anything emitted between the send and the open is not delivered on it. In the Go SDK's beta API, call `StreamEvents` first and `client.Beta.Sessions.Events.Send` second:

```go
stream := client.Beta.Sessions.Events.StreamEvents(ctx, session.ID, anthropic.BetaSessionEventStreamParams{})
defer stream.Close()

if _, err := client.Beta.Sessions.Events.Send(ctx, session.ID, anthropic.BetaSessionEventSendParams{
    Events: []anthropic.BetaManagedAgentsEventParamsUnion{{
        OfUserMessage: &anthropic.BetaManagedAgentsUserMessageEventParams{
            Content: []anthropic.BetaManagedAgentsUserMessageEventParamsContentUnion{{
                OfText: &anthropic.BetaManagedAgentsTextBlockParam{
                    Text: "Plan three days in Lisbon",
                },
            }},
        },
    }},
}); err != nil {
    panic(err)
}
```

The handler then reads the reply with `stream.Next()` from a stream that was already open when the message went out.